**How do I avoid re-downloading every Claude Academy enrollment each night?**

*My nightly job pulls the whole list for our Claude Enterprise org from the Admin API. Is there a way to fetch just the changes?*

Yes. Save the largest `updated_at` value that you've read so far, and pass it as `updated_at_gte` on the next run. In the Python SDK:

```python
client = anthropic.Anthropic()

last_updated_at = "2026-10-08T18:04:10.250000Z"

enrollments = client.organization.academy.enrollments.list(
    updated_at_gte=last_updated_at,
    order_by="updated_at",
    order="asc",
    limit=1000,
)
```

This lists the enrollments, meaning members' course records, that changed since that timestamp, oldest change first. The filter has gaps: it can return unchanged enrollments, and it doesn't report ones that leave the list.